The model picker in a grant-tracking app for nonprofits was copied straight from the Claude API's list. Behind it, an agent reads deadlines from foundations' websites, and production traffic goes through Claude Platform on AWS. Which entries should the developer remove?

Three should go. For the browser and computer use SDK toolsets, which are in beta in the Python and TypeScript SDKs, Claude Platform on AWS lists everything that the Claude API lists except Claude Mythos 5.2, Claude Mythos 5.1 and Claude Mythos 5.

The picker then holds 11 models, all through the Messages API: Claude Haiku 5.5; Claude Sonnet 5, 5.5 and 5.6; Claude Opus 4.8, 5, 5.5 and 5.6; and Claude Fable 5, 5.1 and 5.2. This list applies to Claude Platform on AWS only, since Amazon Bedrock has a different list of its own.